**The working folder for a vendor risk review in Claude Cowork**

The working folder is a single folder on the user's computer that holds the files for the review: the vendor's SOC 2 report, its questionnaire responses, the DPA (data processing agreement) and MSA (master services agreement), and the company's risk framework. The user drags those files in and gives Claude access to the folder in the Claude desktop app. Claude reads from it, then writes the scored memo and the mitigation list back to the same place.